Tech in TaRL is an initiative of Pratham, the education nonprofit founded in India. TaRL stands for Teaching at the Right Level, and the initiative is an AI-powered teacher support system. Anthropic's customer story on Pratham described the partnership between the two organizations as already expanding and said that Anthropic would support Tech in TaRL. A randomized controlled trial of the system was planned for several thousand students.